The ThunderPhone connector, which gives Claude access to a workspace on the ThunderPhone voice AI platform, can import agents that already exist elsewhere. ThunderPhone's listing in the Claude marketplace names four services from which existing agents can be imported: Vapi, Retell, ElevenLabs and Bland.